A board-game publisher has an agent that digests community forum threads every Sunday. It ran for months, then one Sunday it failed with a vague "unknown" error and has not fired since. The developer changed nothing that week.

A retired model is a cause worth checking. The job is a scheduled deployment in Claude Managed Agents (beta), which runs one version of an agent on a cron schedule. If that agent version, its advisor, or an agent that it lists uses a retired model, the next scheduled trigger fails, records a deployment run with `error.type: "unknown_error"`, and pauses the deployment. All three places need a look, since the main agent's own model may be fine.

The fix is to update the agent, update the deployment with the same agent ID in `agent`, and unpause. Claude Platform on AWS differs: there the deployment stays active and records `session_creation_rejected_error` runs.